**Porting an agent inventory script from TypeScript to Go: anything to watch with lists?**

Yes, pagination behaves differently. With Claude Managed Agents (beta), TypeScript and Python auto-paginate when you iterate the list result directly. In every other Anthropic SDK, Go included, iterating the plain result of a list call returns just one page. A line-by-line port from `client.beta.agents.list` to `client.Beta.Agents.List` would therefore cover only the first page of agents.

Those SDKs do offer an auto-paginating iterator, but it is exposed through a separate method. It follows the `next_page` cursor from each response and moves forward only. Use that method, or write the loop yourself by passing `next_page` as the `page` parameter until it comes back `null`.